**`model.inference_geo` limits who can join a roster**

`model.inference_geo` pins an inference geography for an agent in Claude Managed Agents (beta), and in a multiagent setup it also decides which agents a coordinator may list in its roster, the agents it delegates to:

- A pinned coordinator can roster only agents pinned to the identical value.
- An unpinned coordinator can roster only unpinned agents.

Any other mix, including two different values or one unset pin among set ones, makes the save of the agent fail with a 400 validation error.